Three weeks into her job, junior attorney Priya finds a clause in a vendor agreement that she can't accept on her own authority. She doesn't know whether it should go to the general counsel, finance or someone else, so she starts messaging colleagues to find out.

The `/escalation-flagger` skill answers that question. It ships in the Commercial Legal plugin for Claude Cowork, and it routes a contract issue to the right approver according to the escalation matrix in the team's practice profile. It also drafts the ask, so Priya has a request to work from.

The practice profile is the document that the plugin's `/cold-start-interview` skill writes after learning how the team handles commercial contracts. If an admin manages plugins, Commercial Legal may not be available to Priya yet.